**When an agent needs to answer in typed JSON**

A developer building on the Claude Agent SDK in Python or TypeScript who wants the agent's answer as typed JSON uses the feature called structured outputs. If the same application also enables partial messages to display progress in real time, it will see the JSON arriving piece by piece in tool input chunks (`input_json_delta`) that nothing has validated yet. Validated JSON exists in one place only, the `structured_output` field on the `ResultMessage` that ends the run.